Effort is a Claude API parameter that shifts the balance between how thorough Claude is and how economically it uses tokens. It lives inside the `output_config` object, in the shape `output_config: {effort: ...}`, where the dots stand for the chosen level. A request at the `medium` level, for example, carries:

```
output_config: {effort: "medium"}
```